**`tool_use_id` in bash tool audit records**

`tool_use_id` is the value that ties a `tool_result` block to the `tool_use` block Claude sent, for example `toolu_01A09q90qw90lq917835lq9`. Written into an audit log for the Claude API bash tool (`bash_20250124`), it connects a logged command to the request that produced it. It is one example of linking data, and the end user is another. The general rule is to include whatever ties the record to the request in the application.